Marcus is used to Claude checking with him before it saves an email draft or touches a CRM record. He has just set up a pipeline job to run on its own every Monday, and he assumes it will be equally cautious.

That assumption needs checking. With connectors, the links that let Claude search and act in tools like email or a CRM, Claude asks for approval before an action such as saving a draft or changing a record, depending on the user's permission setting. Scheduled tasks are separate: they have their own approval mode, and a new scheduled task may be set to act without asking. After creating his Monday task, Marcus should open it and check its mode. He should do the same for each new scheduled task he creates.